After tightening her company's rules for MCP servers, an IT administrator named Oksana wondered whether a developer could dodge them by switching a server off and on again mid-session. In Claude Code that trick fails, because the policy is evaluated more than once.

Before Claude Code loads an MCP server, including one deployed through `managed-mcp.json`, it runs three checks in a fixed order. First it merges the lists from the settings scopes. Second it checks the denylist, `deniedMcpServers`. Third it checks the allowlist, `allowedMcpServers`, which some servers skip. Claude Code repeats the whole sequence when a user reconnects a server or turns a disabled one back on in `/mcp`.

Two cases differ. The desktop app's connectors have their own controls, and other in-process `type: "sdk"` servers, registered by the app that started the session, skip all three checks.